Rafael's inventory agent tried to update one quantity in its notes, but the text it wanted to change appeared on three lines. He is deciding whether his Python backend should pick one, change them all or crash.

The Claude Cookbook's sample handler for the Claude API memory tool, `memory_20250818`, does none of these. Its `str_replace` command returns an error string when `old_str` is missing or ambiguous, and leaves the file untouched:

```python
if old_str not in content:
    return f"Error: old_str not found in {path}"
if content.count(old_str) > 1:
    return f"Error: old_str appears {content.count(old_str)} times; be more specific."
```

The second message asks for a more specific string. The handler's dispatcher treats other failures the same way: an unrecognized command returns `Error: unknown command '...'`, and any exception is caught and returned as an `Error: ...` string rather than raised.